# Troubleshooting: the Auto mode safety check isn't on the model I expected

Applies to Claude Desktop on 3P, where Claude Code's built-in safety check reviews Auto mode actions that the model provider doesn't review, and `autoModeClassifierModel` chooses the check's model.

**The check runs on the session's own model.** The default is Claude Sonnet 5 (some sessions use a different model), requested by Claude Code's ID, for example `claude-sonnet-5` on a gateway or `us.anthropic.claude-sonnet-5` with your region's prefix on Amazon Bedrock. The check can fall back to the session's model when `inferenceModels` omits that exact ID or when its first request in a session fails.

**The key seems to do nothing.** See whether it names Claude Opus 5, Sonnet 5.5, or Opus 5.5. Claude Code disregards those IDs and chooses as if the key were absent. Claude Desktop also ignores a value it can tell isn't your provider's ID for an Anthropic model, such as the Claude API's ID on Amazon Bedrock.

**Every reviewed action is blocked.** A provider that refuses the ID causes this for all actions that the built-in check reviews.

**A user set `CLAUDE_CODE_AUTO_MODE_MODEL` without result.** Tasks and Code sessions ignore this environment variable in `~/.claude/settings.json`, a shell profile, the device's environment variables, and variables saved in Code. Before Claude Desktop 5.11492.0, Code sessions could use it from the last three.

**The logs show no requests to the chosen model.** Retest: quit and reopen Claude Desktop, start an Auto mode session on a different model, have Claude call a connector tool (select **Continue** if Code shows **Stop** and **Continue**), and check the provider's or gateway's logs. If they are still empty, a `verdict` line from the test in the diagnostic report's `cli-diagnostics-log.txt` means the provider did the review, as expected.